**Model check: the extra test for multi-model conversations**

"Model check" names the second test that replayed `thinking` blocks meet on the Claude API when a harness routes one conversation to more than one model. Typical triggers are a cheaper model for easy turns, a fallback used while the primary is unavailable, and an upgrade from the model the conversation began on. It belongs to preserved thinking and shares the response with the prefix check, the test of whether the conversation before a block is unchanged.